# Tabletop drill: facilitator's cards for a sandbox compromise

Use these cards to rehearse a manual sandbox stop on self-hosted Claude Managed Agents. Read each prompt aloud, let the team answer, and compare with the notes.

**Setup.** Participants whose Claude Console organization already has self-hosted access should sign in to the Claude Console and switch to that organization. A team without access requests it from its Anthropic account team.

**Card 1: "The suspect session has ended, and its owner wants the output files."**
A good answer names both risks. Stopping the sandbox of an ended session can delete its files. Copying them first leaves the suspect code running throughout the copy. The team has to choose before the stop.

**Card 2: "The agent edited its memory just before we stepped in."**
Edits that the worker hasn't uploaded are lost in the manual stop.

**Card 3: "The sandbox is dead. Which secrets do we replace?"**
Each credential that the sandbox could read gets revoked and replaced, such as the environment key of a worker that polls for work. Ask whether the server API key was readable, because code with that key can unpause agents.

**Card 4: "A leaked key opened an event stream before we revoked it."**
The stream may still be live. Streams opened by a leaked key or a worker token can stay open until the servers are restarted.

**Card 5: "Someone proposes restarting right now."**
The team should first establish whether the server has a database. Without one, the restart erases the server.

**Card 6: "A second stream came from a single sign-on token."**
That stream ends a minute after its token expires.

**Debrief.** Record who decides on copying files, which credentials a sandbox can read, and whether each server has a database.